A developer's skill adoption dashboard lists names from the start of the alphabet and then stops. Colleagues insist that skills later in the alphabet are in daily use.

The script is reading only the first page. Get Skill Usage (`/v1/organizations/analytics/skills`, for Claude Enterprise organizations, `read:analytics` scope) sorts results by skill name and uses cursor-based pagination. Its response has two top-level fields: `data`, an array of skill rows, and `next_page`, an opaque cursor for the following page. The final page looks like this, with rows omitted:

```json
{
  "data": [],
  "next_page": null
}
```

A string in `next_page` means more rows remain, and null means there are no more results. The dashboard should keep fetching and collecting `data` until it sees null. Because the cursor is opaque, the script should not parse it or build its own.